**Q: How granular are connector controls on Claude Enterprise custom roles? All-or-nothing per app?**

They go down to the individual tool. On the Connectors tab of the role editor, you can apply a level to all connectors, to each connector, or to each tool on a connector. The three levels are "Always allow," "Always ask," and "Blocked."

To treat one connector's tools differently from each other, set that connector to Custom, which lets you set each of its tools individually. For example, a role could have some Google Drive tools on "Always allow" and others on "Blocked." These settings affect only members whose role is set to "Custom."